**Checking a login form without clicking through it again**

After every tweak to his validation code, Felix switches to the browser, types a bad email address, submits, and reads the error text. He has done it a dozen times today.

Claude Code's Chrome integration can run that check on his local web app. With the Claude in Chrome extension installed (version 1.0.36 or later), Felix starts `claude --chrome` and enters:

```text
I just updated the login form validation. Can you open localhost:3000,
try submitting the form with invalid data, and check if the error
messages appear correctly?
```

Claude navigates to the local server, interacts with the form, and reports what it observes. The actions run in a visible Chrome window in real time, so Felix can watch. The integration requires signing in with `/login` on a Pro, Max, Ultra, Team, or Enterprise plan and isn't supported in Windows Subsystem for Linux (WSL).